**Which model IDs can I use with self-hosted sandboxes in Claude Managed Agents? I'd like a Haiku model for one agent and an older Opus for another.**

Both are covered. The feature is in beta (header `managed-agents-2026-04-01`) and supports 20 models:

- Fable: `claude-fable-5-2`, `claude-fable-5-1`, `claude-fable-5`
- Mythos: `claude-mythos-5-2`, `claude-mythos-5-1`, `claude-mythos-5`, `claude-mythos-preview`
- Opus: `claude-opus-5-6`, `claude-opus-5-5`, `claude-opus-5`, `claude-opus-4-8`, `claude-opus-4-7`, `claude-opus-4-6`, `claude-opus-4-5-20251101`
- Sonnet: `claude-sonnet-5-6`, `claude-sonnet-5-5`, `claude-sonnet-5`, `claude-sonnet-4-6`
- Haiku: `claude-haiku-5-5`, `claude-haiku-4-5-20251001`

For the Haiku agent, pick either of those two IDs. For Opus, `claude-opus-4-8`, `claude-opus-4-7`, `claude-opus-4-6` and `claude-opus-4-5-20251101` are supported alongside the Opus 5 models. Copy the IDs exactly, including the date suffix on `claude-opus-4-5-20251101` and `claude-haiku-4-5-20251001`.